Setting `defer_loading` to `true` on a Claude API tool removes that tool's definition from the initial system prompt.

```json
"defer_loading": true
```

The definition arrives later, on demand, at the point where the tool search tool returns a `tool_reference` for it. A deferred tool can't also carry `cache_control`, and the wait tool (`wait_20261101`) rejects the property with a 400 error. The computer use and browser use toolsets take it for each member inside `configs`, and `mcp_toolset` covers it in the MCP toolset configuration.